**A scroll speed above 10 shows as 10 in Claude Code**

If you gave Claude Code a wheel multiplier higher than 10 through the `CLAUDE_CODE_SCROLL_SPEED` environment variable, the interactive speed dialog will still read 10, since that is its maximum. Pressing `Enter` to save there stores 10 and not your higher number. The dialog and the variable control one shared value, and the dialog records it in `~/.claude/settings.json`. That dialog belongs to `/scroll-speed`, the scroll-tuning command for fullscreen rendering, which is a research preview.